**Q: My Claude API agent caches fine for a few turns, then cache reads collapse partway through a task. What should I be hunting for?**

Audit for mid-task changes that break the prompt cache:

- Dynamic content above a cache breakpoint.
- Changing `thinking` or top-level `effort` between requests. Treat either as starting the cache over.
- Setting or changing a structured-output format.
- Switching `speed`.
- Changing a task budget mid-task.
- Context editing, where every pass breaks the cache.
- Switching models mid-conversation, because caches are per-model.

One more cause comes from the API side. When the API drops a thinking block, the messages cache changes from that block onward. Compare the request where reads fell with the one before it, and check each item against that pair.